Hannah Cole, the only IT person at a small county office, searched Claude Desktop's sign-in screen for a place to type the Claude for Government address and found nothing. On her Windows machine she could not even spot a **Help** menu.

Claude Desktop has a built-in configuration window for this job, but it stays hidden until developer mode is on. To turn it on, Hannah opens **Help**, chooses **Troubleshooting**, then **Enable Developer Mode**, and confirms the prompt. On Windows, **Help** sits inside the application menu (☰) on the sign-in screen.

The app relaunches with an extra menu named **Developer**, which is where the configuration window is opened. If Hannah returns later to fix the address or export files and finds no **Developer** menu, she goes through the same steps again.